**Request access in AWS** is the starting step for an Amazon Bedrock AWS account that doesn't have zero data retention (ZDR), and it is required even if the account is already linked in Anthropic's Verification Portal. An account that already has ZDR takes a shorter path with no opt-in. For it, you check which end customers (your company's customers) are eligible, move all other traffic to an account without ZDR, and continue with **Check the models and set the retention mode**.